"Build in human oversight" is one of the recommendations for legal professionals adopting AI that Anthropic published in December 2025, drawing on the experience of Associate General Counsel Mark Pike. The reason given is that AI can still hallucinate. The guidance says to always verify citations and outputs, and to use AI for the first pass, triage and drafting, not for final judgment. Pike's own Claude workflows route to lawyers for approval, not around them.